Adaptive thinking, in which the model determines when and how much to think, is what Claude Fable 5.2 uses when a Messages API request omits the `thinking` field. Claude Opus 4.8 treats that omission as thinking turned off. After a move from `claude-opus-4-8` to `claude-fable-5-2`, the thinking tokens are billed as output tokens and count against `max_tokens` together with the response text. Revisit `max_tokens` for each migrated workload, and lower `effort` wherever less thinking is wanted.